Fatima runs product for a gardening advice app built on Claude. She typed five test questions herself, ran out of ideas, and now wonders whether five is anywhere near what teams normally use and whether she must write every one personally.

Those test questions form an evaluation dataset, the set of sample inputs merged into a prompt template during a prompt evaluation workflow. According to the Claude Academy course on Claude with Amazon Bedrock, there are two ways to build one: assemble it by hand, or generate it using Claude.

On size, the course's teaching example starts with just three questions, while real-world evaluations might have tens, hundreds, or even thousands of different records. Fatima can keep her five handwritten gardening questions as a small start, then ask Claude to generate more as she scales up. Every record is then run through her prompt and its response graded.